Does a message drop out of saved history as soon as its marker is removed? The developer of a screenwriting collaborator fears so, and has written a loop that re-tags every old user message before each call to `claude-opus-5-6`.

That loop can go. In multi-turn prompt caching on the Messages API, `cache_control` marks a cache breakpoint, and each turn marks the final block of the final message. Blocks marked on an earlier turn aren't marked again. A request that arrives within 5 minutes still reads them from the cache, and it refreshes their lifetime.

The second turn's `messages` value in the Python SDK can look like this, with the first message now unmarked:

```python
messages = [
    {"role": "user", "content": [{"type": "text", "text": "Draft the diner scene."}]},
    {"role": "assistant", "content": "INT. DINER - NIGHT ..."},
    {
        "role": "user",
        "content": [
            {
                "type": "text",
                "text": "Make the waitress suspicious.",
                "cache_control": {"type": "ephemeral"},
            }
        ],
    },
]
```